**How many retries happen before a Claude Code turn ends in an error**

Two retries is the most that Claude Code makes when a tool call arrives in a form it cannot parse. If the call still cannot be parsed after those attempts, the turn stops and an error is reported. The release notes for version 2.1.307 (October 21, 2026) listed this as an improvement to recovery from unparseable tool calls.